Ahead of booking hours, a tennis-club reservation bot asks Claude a fake question and discards the answer, purely to get the club rules stored in the prompt cache. The developer would rather not generate text that nobody reads.

The Messages API handles this with `max_tokens: 0`, which makes the call a cache pre-warm. The prompt is read into the model, a cache entry is written at any `cache_control` breakpoint, and the call returns at once without output.

```json
{
  "model": "claude-opus-5-6",
  "max_tokens": 0,
  "system": [
    {
      "type": "text",
      "text": "Club rules and court schedule...",
      "cache_control": {"type": "ephemeral"}
    }
  ],
  "messages": [{"role": "user", "content": "warmup"}]
}
```

A user message is still part of the request. Any string with non-whitespace content works as this placeholder; it is read but never answered. The request is rejected with `invalid_request_error` if it sets `stream: true`, `thinking.type: "enabled"`, `output_config.format`, or a `tool_choice` of type `tool` or `any`.